The finance lead at a small software firm is reviewing a proposal to make the company's assistant quote passages from customer manuals. Quotes can be long, and he expects the bill to swell with every excerpt the model returns.

Anthropic's Citations feature, which has Claude reference the exact passages it uses from supplied documents, follows Anthropic's standard token-based pricing model. The June 23, 2025 announcement separates the two sides of the cost. On input, Citations may use additional input tokens to process the documents. On output, users do not pay for the output tokens that return the quoted text itself. The finance lead should therefore allow for possibly higher input usage from processing the manuals, while leaving the returned quotations out of his estimate for output tokens.